**Skills in the HR Plugin**

Anthropic's HR Plugin (`human-resources`) includes six skills. A skill here is domain knowledge that Claude uses automatically when it is relevant. The six are:

- `recruiting-pipeline`
- `employee-handbook`
- `compensation-benchmarking`
- `org-planning`
- `people-analytics`
- `interview-prep`

Skills are listed separately from the plugin's slash commands, which are explicit workflows that the user invokes. The plugin is designed primarily for Cowork and also works in Claude Code.